Some Pro, Max, or Ultra subscribers never want Claude Code to ask about continuing on API credits when they reach their usage limits. Signing in with the subscription's credentials alone achieves that, provided no Claude Console credentials are entered along the way. Claude Code is then restricted to the plan's allocation and the prompt no longer appears. To reset the login this way, run `claude logout` in the terminal and then `claude login`.